**When a skill fails to trigger**

A newly written skill may fail to load when a task calls for it. Anthropic names this as the trade-off of the format: a skill depends on a well-written description to trigger. The recommended fix is to revise that description, the text in SKILL.md stating what the skill does and when it applies. Trying the skill on real tasks and refining the description if it doesn't trigger make up Anthropic's final step for creating an Agent Skill.